Before approving a refactor, a reviewer asks a blunt question: if this goes wrong, which test fails? Nobody on the team can say. The as-tool plan for the support-desk example in Anthropic's single-agent-loop-kit answers that with a break map, a table listing which eval tasks would notice each kind of break. It has seven rows: dropped handoff, lost rule, shortcut, wrong pick, unwanted write, lost thread and unhappy path. Lost thread, for example, is watched by t10 (claims, three turns) and t17 (returns, two turns), and lost rule includes t14 (no full address). An entry of "none" marks a gap to raise. In the plan dated 2026-10-09, "none" appeared for a diagnostics lost thread, for a serial number that does not exist, and for three rules in `diagnostics.md`.